**One birdwatching app, a Java team and a Go team**

Two backend teams support a birdwatching app, one writing Java and the other Go. Both attach the same web restrictions to every request, and the copies have drifted apart. They want a single place for these settings and the correct spelling in each SDK.

In Claude Managed Agents (beta), web search and web fetch are configured once, not per request. The settings sit on the `web_search` and `web_fetch` entries of the agent toolset's `configs` array, which C# and Go call `Configs`.

| Field | Java, PHP | C#, Go |
| --- | --- | --- |
| `allowed_domains` | `allowedDomains` | `AllowedDomains` |
| `blocked_domains` | `blockedDomains` | `BlockedDomains` |
| `max_content_tokens` | `maxContentTokens` | `MaxContentTokens` |
| `user_location` | `userLocation` | `UserLocation` |

Java and PHP use camelCase, while C# and Go use PascalCase. The Messages API fields `max_uses`, `citations` and `cache_control` are not available in Managed Agents.